APIs outside Managed Agents have no routes on a self-hosted Claude Managed Agents server, and that includes the Messages API. Requests for them come back with a `404` error. An application that uses these APIs alongside its agents creates a second SDK client. That client calls either the Claude API or the inference provider, while the first client keeps talking to the self-hosted server for agents and sessions.